Users, groups and organization-wide grants on a project are available in the Claude Compliance API as one list, and the files and documents attached to that project are available as another. Each list has its own GET route beneath the project's ID. Grants, groups and users come from the `collaborators` route, while files and documents come from the `attachments` route:

```
GET /v1/compliance/apps/projects/{project_id}/collaborators
GET /v1/compliance/apps/projects/{project_id}/attachments
```